`ant apply`, the CLI command that syncs a file-defined agent in Claude Managed Agents (beta), also sets how that agent must be changed. The procedure is to edit the agent's file and run `ant apply` again. The update endpoint `POST /v1/agents/{id}` should be avoided for such an agent, because any update made outside the files causes the next `ant apply` to refuse to run.